Two branches of a furniture assembly helper have drifted apart. One calls Claude Sonnet 5.6, the other a much older Claude model, and the developer merging them wants Claude to reason before explaining a tricky step in both cases.

The Anthropic Go SDK needs a different `Thinking` value for each generation. Fable / Mythos 5/5.1/5.2, Opus 4.6+ and Sonnet 4.6+ use adaptive thinking, in which Claude chooses when and how much to reason:

```go
adaptive := anthropic.ThinkingConfigAdaptiveParam{Display: anthropic.ThinkingConfigAdaptiveDisplaySummarized}
newer := anthropic.ThinkingConfigParamUnion{OfAdaptive: &adaptive}
```

Older models take a token budget instead:

```go
older := anthropic.ThinkingConfigParamOfEnabled(2048)
```

That budget has to be at least 1024 and smaller than `MaxTokens`, so 2048 works alongside `MaxTokens: 16000`. The merged code selects the value by model, because the budget form returns a 400 on Claude Sonnet 5.6.